`show-ai-agents` is a skill in AI Agents for GoHighLevel, a MakeBox plugin in the Claude plugin marketplace. It lists the GoHighLevel AI agents, namely Conversation AI chat and SMS bots, Voice AI phone agents and Agent Studio agents. For each one, the skill explains in plain words what the agent does and whether it answers customers now.